**Q: Daily numbers from two sources don't line up. Could timezones be the cause, and what's the recommended fix?**

They could. The `/validate-data` skill in the data plugin of Anthropic's knowledge-work-plugins repository lists timezone mismatches among its common pitfalls: different data sources use different timezones, and the data ends up misaligned. Its examples are event timestamps recorded in UTC set against user-facing dates in local time, and daily rollups that use different cutoff times. The fix it advises is to standardize all timestamps to a single timezone before analysis, with UTC recommended, and to document which timezone was used.